Anyone who runs Terraform with an organization-level Anthropic credential should pin the version of every module, commit `.terraform.lock.hcl`, and review changes to both. The preferred options are narrower: workload identity federation, or a key whose scope is a single workspace. These recommendations make up the least privilege guidance in the docs of the Anthropic Terraform provider.